# Questions and answers: parameter types in the Claude Messages API

The Claude Messages API takes a structured list of input messages at **POST** `/v1/messages` and has the model generate the next message. Several of its parameter types accept more than one form.

**What kinds of message parameter exist?**
There are three. A `MessageParam` is a `UserMessageParam`, an `AssistantMessageParam` or a `SystemMessageParam`.

**How is the model named?**
The `Model` type identifies the model that will complete the prompt. Among its listed values are `"claude-fable-5-2"`, `"claude-opus-5-6"` and `"claude-sonnet-5-6"`, and 18 more are listed besides those.

**Does the `Model` type contain only the listed names?**
No. In addition to the listed values, it allows a plain string.

**What does `MessageCreateParamsContainer` do?**
It identifies a container for reuse across requests. Two forms are valid, namely a string and a `ContainerParams` object.

**Which type controls Claude's thinking?**
`ThinkingConfigParam` is the configuration for thinking. Its members are `ThinkingConfigAdaptive`, `ThinkingConfigBetweenTools`, `ThinkingConfigDisabled` and `ThinkingConfigEnabled`.

**Does every model accept the same thinking settings?**
That cannot be assumed. The `type` values that are accepted depend on the model, so a setting should be checked against the behavior of the model chosen.

**What happens when `thinking` is omitted?**
The result also depends on the model.